**User profiles are not for a platform's own employees**

User profiles are for the end customers of a platform that builds on Claude, meaning the outside companies or people who use its product or service. A platform should not create profiles for its own employees. The platform's own usage of Claude doesn't need a user profile, so the profiles it creates represent customers only.